# Decision guide: choosing the models in `fallbacks`

Server-side fallback, in beta on the Claude API under the header `server-side-fallback-2026-07-01`, retries a refused request on another model. These questions settle what goes in the `fallbacks` field.

**Does the requested model have any fallback models?** Some have none, Claude Haiku 5.5 among them. Listing fallback models for such a model returns a 400 error:

```text
'{model}' does not support the `fallbacks` parameter.
```

In that case, remove `fallbacks` and do the retry in your client.

**Which models may be named?** Only the permitted fallback models, which appear as `allowed_fallback_models` on `GET /v1/models/{model}`. Retrieve the model with the beta to see them. Three kinds of entry fail with `'{entry}' is not a valid fallback target for '{model}'`: a model outside that list, the requested model itself, and a model you can't access.

**How many can be named?** Up to three. A fourth brings `fallbacks: List should have at most 3 items after validation, not {count}`. Two entries that resolve to one model are also rejected, so remove one of the pair.

**When is a list worth trying instead of `"default"`?** If requests using `"default"` still come back refused, the refusal category might lack a recommended model that you can access. Naming permitted models explicitly is the next thing to try.

**Will a list cover every refusal?** No. Server-side fallback never retries certain refusal categories.